Identity provider management of access levels changes how Claude Tag channel managers are activated on the Enterprise plan. A level can't be changed on the Members page in that setup, and adding someone as a manager of a Slack channel doesn't move them to **Custom roles**, the level the role requires. The working method is to put the channel managers in an identity provider group and map that group to the **Custom roles** level.